A security researcher has watched attackers abuse a Model Context Protocol (MCP) feature, and no fix to the feature itself closes the hole. She knows that retiring anything from MCP normally takes at least a year and wants to know whether that wait can be cut.

Expedited removal, defined in SEP-2596 (MCP's feature lifecycle policy, created 2026-04-17), fits her case. The twelve-month minimum deprecation window MAY be shortened when a feature presents an active security risk. That means a vulnerability with a published security advisory or documented in-the-wild exploitation, for which no in-place mitigation exists.

A floor remains: the shortened window MUST provide at least ninety days between the feature becoming Deprecated and its earliest removal. Her case should therefore cite the advisory or the documented exploitation and show that in-place mitigation is unavailable. Shortening also requires Core Maintainer approval under the governance decision process.